A game studio uses the Claude API to write dialogue for side characters. Before a heavy month of content production, the producer asks how high the API bill is allowed to go. The developer digs through an old spreadsheet in which a former teammate once typed a monthly ceiling, and nobody knows whether it is still right.

The current figure lives in the Claude Console, on the spend limits page:

```
https://platform.claude.com/spending/spend-limits
```

A spend limit is the maximum monthly cost for API usage. It comes with the organization's usage tier, and an organization can move to a higher tier over time, so a number copied long ago may be stale. Per-minute request and token caps are a different kind of limit and appear on a separate Console page, `https://platform.claude.com/spending/rate-limits`.